If the Admin API key you are replacing reads more than its own organization, a new key made in claude.ai won't match it, because such a key covers your organization only. Go to https://admin.claude.com/api-keys, the API keys page under **Identity and access**, where keys spanning every organization under a parent are created and deleted. Creating them requires a parent organization that includes a Claude Enterprise organization and is enrolled in Centralized Management.